Midway through the month, the head of a marketing department wants to see, person by person, which Claude spending cap actually applies and how much has been used so far. The Claude platform's organization API has an endpoint for this:

```
GET /v1/organizations/spend_limits/effective
```

It lists each member's effective spend limit together with that member's period-to-date spend, meaning the spend so far in the current limit window. Each per-member row of this effective-limit report is a `SpendSummary` object.

The report also helps when a configured `SpendLimit` object has a `null` amount. A `null` there means only that no numeric cap is configured at that scope, and the effective report shows whether a limit applies. The department head asks a developer to call the endpoint and compare each member's spend with the limit.